**GitOps question: when is it safe to re-enable automated sync after upgrading self-hosted Claude Managed Agents on Kubernetes? We turn it off in Argo CD beforehand.**

Turning it off is correct, since automated sync from Argo CD or a similar tool can undo your changes and restart what you stop. Two conditions must both hold before it goes back on:

1. Everything runs again.
2. The tool's source matches what you deployed.

The second condition is easy to overlook. If you edited values files for the new release, get those edits into the source that Argo CD syncs from first. Disable sync at the start of the maintenance window, before you stop the dispatcher, sandbox pods, or servers.